**I'm new to Claude, and my team lead asked me to find out how Claude Opus 4.8 was tested for safety before we build on it. Does Anthropic have some kind of report for that? I don't know what to search for.**

Look for the system card. The Claude Opus 4.8 system card is the document that covers the safety evaluations and the deployment decisions for that model. Anthropic publishes it at this address:

https://www.anthropic.com/claude-opus-4-8-system-card

Note that the link is on www.anthropic.com, not on platform.claude.com. The name is also easy to confuse with the system prompt, which is a different thing. The system prompt is what Claude Opus 4.8 uses on claude.ai and the Claude apps, while the system card is the safety and deployment report that your lead wants.